**The `mcp-gateway` deployment directory for MCP Tunnels on Docker Compose**

The `mcp-gateway` directory, with its `config` and `tunnel-data` subdirectories, is the first thing to create for a Docker Compose deployment of MCP Tunnels (private beta), the method meant for single hosts or VMs.

```shell
mkdir -p mcp-gateway/{config,tunnel-data}
cd mcp-gateway
sudo chown 65532:65532 tunnel-data
```

The `chown` matters because the container runs as UID 65532 and has to write into `tunnel-data`, which is bind-mounted.